A change to the configuration of an organization's Google Drive integration has its own entry in the Claude Compliance API feed, separate from the entries for enabling or disabling the integration. A client reading `GET /v1/compliance/activities` can rely on `integration_id` being present in that entry, because the field is required. It cannot rely on `folder_id`, which may be omitted or set to null. Entries of this kind have the type `claude_gdrive_integration_updated`.